**Q: What does `multi_file_unavailable` mean on a Compliance API Artifact download?**

It comes with a `422` status, in `error.details.error_code`, from `GET /v1/compliance/apps/code/artifacts/{artifact_id}/versions/{version_id}`. It means the version cannot be returned as a single file, for example because it has more than one file.

Read the error's message. When it says to, repeat the request with `multi_file_format=zip` to ask for a ZIP archive:

```bash
curl "https://api.anthropic.com/v1/compliance/apps/code/artifacts/$ARTIFACT_ID/versions/$VERSION_ID?multi_file_format=zip" \
    -H 'anthropic-version: 2026-10-21' \
    -H "Authorization: Bearer $ANTHROPIC_COMPLIANCE_API_KEY"
```

The parameter doesn't fix every case. A Claude Doc's or a Claude Sheet's version with more than one file gets this same error with or without it.